A tool rental chain wants a small status page that shows which outside-service keys Claude has available in Slack. The page only displays; it never edits. The developer is asked what permission its key needs.

Those keys are credentials held in a Claude Tag Bundle, and the Claude Tag API reads them with an Enterprise Admin API key placed in `ANTHROPIC_API_KEY`. Reading requires the `read:claude_tag` scope, which is enough for an audit like this one. Making changes, such as adding a credential or rotating its secret, requires `write:claude_tag`. The status page can go without that second scope until someone wants a button that replaces a key. The job also needs the Bundle's `capp_` ID. The API is in beta, and only Claude Enterprise organizations have access to it.